**A credential that saves but fails on every request**

A successful save in claude.ai doesn't prove that an OAuth 2.0 client credentials setup will work through Claude Code's self-hosted Agent Proxy. When the client secret or private key lives on the proxy's side, adding a resource or additional parameters passes the form, yet each request made with that credential gets refused. Additional headers fail earlier, because the form won't save that combination. Both limits apply when the secret or key is a secret reference, saved as `secret:<id>`.